To check whether your model can be used when an agent writes a program that runs many agents, look for its ID here. Haiku has `claude-haiku-5-5` and `claude-haiku-4-5-20251001`. Sonnet has `claude-sonnet-5-6`, `claude-sonnet-5-5`, `claude-sonnet-5`, and `claude-sonnet-4-6`. Opus has `claude-opus-5-6`, `claude-opus-5-5`, `claude-opus-5`, `claude-opus-4-8`, `claude-opus-4-7`, `claude-opus-4-6`, and `claude-opus-4-5-20251101`. Mythos has `claude-mythos-5-2`, `claude-mythos-5-1`, `claude-mythos-5`, and `claude-mythos-preview`. Fable has `claude-fable-5-2`, `claude-fable-5-1`, and `claude-fable-5`. All of these are supported for workflow runs in Claude Managed Agents (beta).